`anthropic_beta_tunnel`, the MCP tunnel resource of the Anthropic Terraform provider, has its own authentication rule. It must be managed with a workload identity federation token that carries the scope `workspace:manage_tunnels` or `org:admin`. The API refuses API keys for this resource, and it also refuses logins made with `ant auth login`. The token determines ownership as well: the tunnel belongs to the workspace of the token used.